Pricing a plan to speed up a Claude workload takes measured data, and so does checking the eval on which the changes will be judged. The eval check is done ahead of every measured latency search, meaning every staged comparison of many changes on an eval. Both the prices and that check draw on one run: the current setup with no candidate change, executed twice side by side. That is the baseline run, the same one whose two halves reveal the noise in seconds and in quality.